**Q: My `./agents/setup.sh` run for the road trip planner died halfway through. Do I have to delete everything and start from scratch?**

There is no need to start over. The setup script in Anthropic's road trip planner quickstart runs `ant apply`, which writes each resource into the lockfile `claude-lock.json` as soon as that resource exists. A run that fails partway therefore picks up where it stopped when you run it again.

Re-running also has a purpose after a run that completed. In that case `ant apply` reads the files for the vault, the environment and both agents (the planner and the reviewer) and applies any edits you made to them.